"Where will this actually run?" is the question a tech lead leaves on a design doc for a food-truck permit assistant. The author had planned a reusable bundle of instructions and scripts without picking a home for it.

For Agent Skills, the answer shapes the design, because the product surface determines the exact runtime environment. On the Claude API, a Skill has no network access and cannot install packages, so it relies on pre-installed ones. In Claude Code, it has full network access and should install packages only locally, since global installation is discouraged. On claude.ai, network access may be full, partial or absent, depending on user or admin settings. The author picks the Claude API, drops a step that scraped a city website, and checks each dependency against the package list in the code execution tool documentation.